**Q: DeepIP in Claude only searches patent documents, correct? I'd need something else for decisions and case law.**

No, the DeepIP connector reaches past patent documents. Its listing in the Claude marketplace says Claude can use it to search decisions of the USPTO PTAB (the Patent Trial and Appeal Board of the United States Patent and Trademark Office), telecom standards documents, non-patent literature, and case law. The case law coverage includes German federal case law, which the listing also refers to as German RIS. The connector's tools include searchPtabDecisions, searchStandards, searchNpl, searchCaseLaw and searchGermanCaseLaw, along with getPtabDecision and getGermanCaseLaw. These sit beside the connector's patent search and patent lookup functions, and every one of them is read-only retrieval.